**Some of my `anthropic.session.turn` spans have no agent ID and no input messages. Is my exporter dropping attributes?**

Probably not. Check `gen_ai.agent.name` first. If it reads `anthropic.advisor`, the span describes a turn on an advisor thread of a Claude Managed Agents session, and the Claude API leaves four attributes off such spans by design: `gen_ai.agent.id`, `gen_ai.agent.description`, `gen_ai.system_instructions` and `gen_ai.input.messages`. On that thread, `gen_ai.request.model` names the advisor's model rather than an agent's. An OpenTelemetry query that groups turns by `gen_ai.agent.id` will therefore miss advisor turns, so filter on the name `anthropic.advisor` to find them.